# Worked Example: Growing a Claude Code Plugin Manifest

This example builds up a Claude Code plugin's `.claude-plugin/plugin.json` in three stages, following the manifest reference in Anthropic's plugin-dev plugin.

**Stage one** is the smallest working manifest, `{"name": "hello-world"}`. With nothing but `name`, the plugin depends entirely on default directory discovery.

**Stage two** separates experimental commands from stable ones. The `commands` field takes a string or an array of strings and defaults to `["./commands"]`. Setting it to `"./experimental-commands"` adds that folder, and the default `commands/` directory still loads, because custom paths supplement it and do not replace it.

The new path has to obey the rules for component fields. It is relative, it begins with `./` to mark the plugin root, it avoids `../`, and it uses forward slashes, which are required on Windows too. An absolute path such as `"/Users/name/plugin/commands"` would be invalid.

**Stage three** adds a hook. The `hooks` field holds either a path to a JSON file (default `"./hooks/hooks.json"`) or an inline object. One short hook fits the guidance that simple plugins may use inline configuration under 50 lines:

```json
{
  "name": "hello-world",
  "commands": "./experimental-commands",
  "hooks": {
    "PreToolUse": [
      {
        "matcher": "Write",
        "hooks": [
          {
            "type": "command",
            "command": "bash ${CLAUDE_PLUGIN_ROOT}/scripts/validate.sh",
            "timeout": 30
          }
        ]
      }
    ]
  }
}
```

Here `PreToolUse` is the event name, `Write` is the matcher, and the inner `hooks` list holds one action of type `command` with a `timeout` of 30. If the plugin becomes complex, the reference points to an external JSON file, and to separate files for different contexts when there are multiple hook sets.